**Effort tier and compaction trigger for BrowseComp**

The effort tier and the compaction trigger are the two settings to look up for a strict reproduction of Claude's published BrowseComp score. Effort tells Claude how hard to work, and the trigger sets when server-side compaction takes place in a long run. The model card lists the exact values at which the BrowseComp number was reported. When an exact match to the published setup is not required, the values already configured in the Claude Cookbook's agentic search harness for the Messages API are a good default.